After a month of use, the owner of a profitable dog-grooming salon notices that her business report shows green every time. She starts to wonder whether it is telling her anything.

The thresholds file for the business-pulse skill in Anthropic's Small Business plugin anticipates this. It advises revisiting the thresholds after 4 weeks of use, because the defaults are conservative starting points and "a healthy business will feel like it's always 🟢."

The recommended fix is to tighten the cutoffs so that they reflect where the owner actually wants to act. If the salon owner would act on a revenue dip smaller than the default -5% red line for month-over-month revenue, she can move that line in thresholds.md. Her four weeks of constant green are the point at which the file suggests making such edits.